A recipe and meal-planning app sends its Claude requests through Claude Models on Google Cloud (Anthropic managed). Its developer is preparing for Anthropic's safeguards program and would like the whole app to be registered as a single identity. A script that creates the first record is nearly ready to run.

In Enterprise Frontier Safeguards (EFS), those records are user profiles. They are created when customers are onboarded, and once EFS is on for a workspace, Anthropic can refuse requests that lack an approved profile ID. The arrangement the developer wants is one user profile for the whole application.

On Claude Models on Google Cloud (Anthropic managed), and equally on Claude Platform on AWS, this arrangement starts with a question to the Anthropic account team, asked before any user profiles are created. The script should stay unrun, even for a single profile, until the developer has asked the account team.